A data engineer at a pet supply company needs the staff assistant to answer questions about sales trends, and he wants one approach that survives whichever cloud the company settles on. The merchant agent in Anthropic's commerce-agents repository has such a method: `MerchantBackend.execute_analysis_query`, which applies to merchant deployments with `enable_analysis` on. It runs in the deployer's own infrastructure and returns an ordinary tool result, so it works on the Anthropic API, GCP Vertex AI, AWS Bedrock, Microsoft Foundry, and an in-house gateway alike. The retail example uses this query method. It mounts the hosted code execution sandbox only when this variable is set:

```bash
MERCHANT_ANALYSIS_CODE_EXECUTION=1
```

That sandbox is served only by the Anthropic API and by Foundry deployments hosted on Anthropic.